Keeping the official catalog of public Model Context Protocol (MCP) servers online takes ongoing work: watching uptime, monitoring the service, responding when incidents happen, and developing the service further. Operation, reliability, and evolution of that catalog all fall to the MCP Registry Working Group. The service in question is the official MCP Registry, which runs at `registry.modelcontextprotocol.io`.